Sometimes the fast case is the awkward one. A game studio's bot compiles shaders, tells Claude the compile is underway, and the compile finishes two seconds later, before Claude has replied. The developer's fix was to append another message from the user side containing the outcome.

That fix fails under the rules for async tools on the Claude API, where a slow custom tool call first gets a running result (`"status": "running"`) and later a late result with the same `tool_use_id`. Two results for one call must have a response from Claude between them. An extra `user` message is no separator, since the API merges consecutive `user` messages.

The application should hold the compile output while the request is in flight. Once Claude's response to that request comes back, the late result goes in the `user` message that follows it. This applies on any model that supports async tools.